**One Haiku model, and two each from four other families**

Among Haiku models, only `claude-haiku-5-5` appears on the list. Sonnet contributes `claude-sonnet-5-5` and `claude-sonnet-5-6`, and Opus contributes `claude-opus-5-5` and `claude-opus-5-6`. Fable adds `claude-fable-5-1` and `claude-fable-5-2`, while Mythos adds `claude-mythos-5-1` and `claude-mythos-5-2`. These nine IDs are the supported models for prefix checks on thinking blocks, a Claude Platform feature with stable status that compares the content preceding thinking sent back in a request.